**Egress fields on the `network` update entry**

`previous_allow_mcp_servers`, `current_allow_mcp_servers`, `previous_allow_package_managers` and `current_allow_package_managers` are optional, nullable booleans on the `network` entry of an `environment_updated` activity in the Claude Compliance API. The first pair says whether MCP server egress was allowed before the change and is allowed after it, and the second pair does the same for package-manager egress. A `previous_` field is unset when the previous networking mode has no such setting, and a `current_` field is unset when the new mode has none.